On Monday morning a data analyst at a language-learning app is asked for a recap of the recent tests that compared different versions of the product, and for a new test to be set up afterward.

Her company runs those tests in GrowthBook, an open source feature flagging and experimentation platform, and the GrowthBook MCP Server lets AI assistants interact with it. In the Claude marketplace it appears as the Growthbook plugin. Its tools for experiments and their data include `get_experiments`, `create_experiment`, `get_metrics` and `get_attributes`. Three of those names begin with "get" and one begins with "create," so the set spans both retrieving information and making a new experiment.

For the recap, she can use a request that the plugin gives as an example: "Summarize my last 20 experiments". Setting up A/B tests is also among the server's stated uses.